**Q: I've already restricted which websites Claude in Chrome can reach. Do I have to build the same list again for the browser inside Cowork?**

No, one list covers both. On Team and Enterprise plans, owners use an allowlist and a blocklist to control which websites Claude can access. Those lists apply when Claude works in the Claude in Chrome extension and when it works in the Cowork built-in browser, the browser that Claude Cowork has inside the Claude Desktop app. There is no separate list to maintain for the built-in browser. A site you add to the blocklist is therefore off limits to Claude in both places, and a site on the allowlist is permitted in both.